Before shipping a wedding-planning service, a developer audits every model in it. A coordinating agent talks to the couple, while subagents (helper agents with their own models) look up venues and caterers. The app sends a revised guest count as system-level guidance midway through, and she assumes each helper's model must be able to accept it.

In Claude Managed Agents (beta), her audit needs only one entry. The guidance is a `system.message` event, and that event lands on the primary thread only. For that reason the API checks just the agent's primary model for mid-conversation system support and does not check subagent models.

If the coordinator's model lacks support, the event is rejected with a `model_does_not_support_mid_conversation_system` validation error. The same rule means the event is not delivered to the subagents' threads.